Priya maintains a tutoring chatbot for a language school, and students report that answers sometimes never appear. She has been restarting everything and hoping. Her app uses Claude through Google Cloud's Vertex AI, so she can instead check each of the five steps that a chat request passes through. Request to Server carries the student's message from the app to her server. Request to Vertex passes it from her server to Vertex AI. Model Processing is where Claude generates the text. Response to Server brings the result back from Vertex, and Response to Client forwards it to the chat window. The whole cycle happens in seconds. Knowing this sequence lets Priya ask which of the five steps failed, and it also helps her design the next version of the system.